A video editor expects some notification when her generated clip is done, and wonders why nothing ever pings her laptop.

The QuickDesign CLI is polling-only: it asks the server for progress, and no inbound webhook calls back to her machine. According to its README, video generations and Advantage+ batches (the 16-concept ad jobs) commonly take 5–15 minutes. It offers three ways to handle the wait. She can block in the foreground with `--wait`. She can fire and forget, saving the request id and resuming later with `wait`. Or she can send the command to the background and follow its log:

```bash
nohup quickdesign video generate ... --wait -o ./out.mp4 > job.log 2>&1 &
tail -f job.log
```